Two contacts, taken in order, help explain why an organization went from 200 responses to a string of 404s on consecutive daily runs. Begin with a person who can open the Security posture page, and find out from them whether the page has been turned off for that organization. Only if it was not turned off do you go to your Anthropic representative. This sequence is the diagnosis step for an organization that stops answering on the Compliance API's Security posture endpoint.